A per-file review report in the `code-quality` example plugin has five parts: overall assessment, critical issues that must be fixed before merge, important issues, suggestions and positive feedback. The steps leading to it are a quick initial scan, deep line-by-line analysis of changed code, evaluation of the impact on related code, a best-practices comparison and a prioritized list of recommendations. Bugs, security, performance, standards compliance and test coverage are the areas examined. The plugin-structure skill of plugin-dev (anthropics/claude-plugins-official) assigns this work to the sample `code-reviewer` agent.